**Q: What order do diagnoses go in on an outpatient claim under the Claude for Healthcare ICD-10-CM skill?**

Citing the ICD-10-CM Official Guidelines for outpatient coding, Anthropic's icd10-cm-skill starts from the principle that a claim reflects the encounter, not the patient's chart. It then orders the codes this way:

1. The reason for the visit, which is the first-listed diagnosis.
2. Conditions evaluated, managed or treated at this visit. A medication refill counts as managed, and so does a line such as "stable, continue current plan".
3. Chronic comorbidities, but only if they were addressed or changed medical decision-making at this visit.

A chronic condition that sits in the chart without being addressed or influencing decisions that day does not qualify under the third item.